Before sending a refused Claude API request through a simple loop of fallback models, check what the request had enabled. One setting moves it off the ordinary path of detecting `stop_reason: "refusal"` and resending to the next model in a list. That setting is Resumable Messages: a declined request that turns them on follows the dedicated procedure called refusals and fallback with Resumable Messages.